**Fixed the key policy. Do I just sit tight until Anthropic sends the recovery webhook?**

Don't wait for it. `external_key.recovered`, one of the beta organization webhook events on the Claude API, might not arrive at all. Confirm the repair of your customer-managed encryption key yourself by repeating the same checks you'd run on a failure:

1. Call `POST /v1/organizations/external_keys/{external_key_id}/validate` with an Admin API key or an `org:admin` token.
2. List workspaces with `include_default=true` and pick those with the key's ID in `external_key_id`.
3. Send a Messages API request in each, with an API key that can act there.

An error such as `cmek_key_disabled` can last a few minutes after a fix, so one seen straight away doesn't show that the fix failed.